**Forecasting advice length for a lighter workload**

A forecast that assumes 4,200 to 5,900 tokens per uncapped consult would overshoot for a lighter agent, where 1,400 to 1,800 tokens is typical. The larger range came from a hard reasoning benchmark, a kind of task that draws much longer responses from the advisor model. Anthropic ran that benchmark to compare `max_tokens` settings on the advisor tool (`advisor_20260301`, beta on the Claude Messages API), so read its results as an indication of relative savings and not as the output level every executor's consults will reach.